Ingrid runs a script that sends one prompt, lets helper agents finish in the background, and records cost and API time from the final result. She wants those numbers to reflect the moment the result is delivered, not the earlier moment when the main turn ended. The script uses the Claude Agent SDK for TypeScript in one-shot mode, where a result can be held back for background subagents. Version 0.3.239 changed such a held-back result to report `total_cost_usd`, `duration_api_ms` and `modelUsage` as of its release, not the turn-end snapshot. Ingrid upgrades to 0.3.239 or later and records those three fields straight from the result. When comparing with older logs, she remembers that earlier versions reported the turn-end values.